# Comparing skill sync and plugin sync in Claude Code

The `CLAUDE_CODE_SYNC_*` environment variables share a prefix but govern two separate mechanisms.

**Skills come from a claude.ai account.** `CLAUDE_CODE_SYNC_SKILLS=1` tells Claude Code to download the skills enabled for that account, and claude.ai authentication is a requirement. Someone who signs in to a terminal session with a claude.ai account already gets these skills synced and doesn't need the variable. In an interactive session, the variable works only on v2.1.323 or later.

Skills can also be refreshed after startup. When an app built on the Agent SDK reloads skills, a resync runs mid-session, bounded by `CLAUDE_CODE_SYNC_SKILLS_INSTALL_TIMEOUT_MS`. The default is 30000 milliseconds. Running past it doesn't stop the reload, which continues with the skills that have arrived while the remaining downloads complete in the background.

**Plugins load from marketplaces.** Synchronous installation, enabled in `-p` mode by `CLAUDE_CODE_SYNC_PLUGIN_INSTALL=1`, has a stage that includes adding marketplaces. `CLAUDE_CODE_SYNC_PLUGIN_INSTALL_TIMEOUT_MS` limits that stage in milliseconds. Past the limit, Claude Code moves on and loads plugins from the marketplaces added so far.

The two timeouts differ most when left unset. The skills resync stops waiting after 30 seconds, while the plugin stage has no default limit and Claude Code waits until it completes. A `-p` job that should not wait without limit at that stage sets the plugin timeout explicitly:

```bash
export CLAUDE_CODE_SYNC_PLUGIN_INSTALL=1
export CLAUDE_CODE_SYNC_PLUGIN_INSTALL_TIMEOUT_MS="60000"
```